**Q: Self-hosted GitLab. `/ship` says `gh can't read a pull request from this checkout`. Fix?**

On a self-hosted GitLab or Bitbucket server, that message from Claude Code's `/ship` command can mean that Claude Code can't use the server's web API yet. A second message, `Claude can't see checks or comments on`, can be a sign of the same problem.

For either one, the fix is to set up your server for Claude Code, and you do that from a terminal. A missing web API connection is what to suspect when, on your company's own GitLab or Bitbucket server, `/ship` opens nothing or Claude can't see checks or comments.